**Why async calls resist trimming**

Long conversations on the Claude Messages API can be shortened by compaction on demand, compaction at a token threshold, or context editing. Async tools, whose calls report through running results and late results over several turns, change how each one behaves.

Compaction on demand drops out entirely. Once `messages` holds a running result or a late result, setting the `compaction` parameter produces a 400 error, and this remains true when no call is running anymore.

Compaction at a token threshold, the `compact_20260112` edit, is separate from that parameter and is supported. It normally lets an application discard the messages preceding the `compaction` block. That permission doesn't apply when a call was still running at the block: the earlier messages must be kept so that the call can go on accepting results, and they stay even after the call ends.

Preserved thinking supplies a second reason for care. After a compaction summary, removing or altering a call that was running at that point, or its latest result before it, can fail the prefix check. So can editing a result that precedes a response with a thinking block, and adding or editing the entry for the wait tool, which Claude calls to wait on running work.

Context editing is supported, but `clear_tool_uses_20250919` skips every async call and all its results, finished or not. Those results can keep the prompt over an `input_tokens` trigger, the default kind. Each new ordinary result can then cause an older one to be cleared, invalidating the prompt cache every time. Setting `clear_at_least` makes the clearing happen in larger batches.